`read:spend_limits` and `write:spend_limits` are the two scopes that govern the Spend Limits API, which is available to Claude Enterprise organizations only. Both are scopes on an Enterprise Admin API key, the credential that all of the API's endpoints require. The HTTP method decides which one applies:

- `GET` endpoints need `read:spend_limits`.
- `POST` and `DELETE` endpoints need `write:spend_limits`.

The organization's primary owner creates the key in claude.ai and chooses its scopes.